While debugging odd substitutions in a meal-kit planner on Claude Opus 5.6, a developer logs the model's reasoning next to each answer. The log shows blank strings, and they suspect their parsing code.

The parser is fine. On Fable 5/5.1/5.2, Mythos 5/5.1/5.2, Opus 4.7+ and Sonnet 5+, the Claude API's thinking display defaults to omitted, so thinking blocks (the content blocks that carry reasoning) have empty text. Seeing it is opt-in through the `display` key of the `thinking` parameter, set to `summarized`. With the Python SDK:

```python
response = client.messages.create(
    model="claude-opus-5-6",
    max_tokens=16000,
    thinking={"type": "adaptive", "display": "summarized"},
    messages=[{"role": "user", "content": "We're out of leeks. What replaces them?"}]
)
for block in response.content:
    if block.type == "thinking":
        print(block.thinking)
```

Without `"display": "summarized"`, `block.thinking` is empty on these models.